The `client requests are open` warning gives the reference point for CPU autoscaling of a Claude apps gateway. A replica logs it while it has more requests open than its concurrent upstream request limit, which is 256 by default. A replica at that limit queues requests without triggering a CPU-based scale-out. Note the CPU level that replicas show when they log the warning, and set the autoscaler's CPU target below that level.